**Which identifier names the channel behind a setting**

An identifier beginning with `slch_` names a channel in the Anthropic Terraform provider's `anthropic_beta_claude_tag_slack_channels` data source, whereas Slack's own channel identifiers begin with `C` or `G`. When tracing where a channel's `enabled` or `environment_id` value comes from, the `slch_` form is the one given for the channel level. It is stored in the read-only String `slack_channel_id`, inside the `slack_channel` attribute of `items.sources.enabled` or `items.sources.environment_id`.

```hcl
output "enabled_channel_level" {
  value = data.anthropic_beta_claude_tag_slack_channels.example.items[0].sources.enabled.slack_channel
}
```